How a regulatory gap is responded to and escalated varies with where a person practices, so Anthropic's regulatory-legal plugin (claude-for-legal repository) stores a practice setting under `## Who's using this` in its practice profile. Users pick in-house, midsize or large firm, solo or small firm with no hierarchy, or government, legal aid or clinic, and they can also say that none of these fits. The question comes just ahead of the regulator watchlist in `/regulatory-legal:cold-start-interview`.